**Q: My MCP client just received an `elicitation/create` request with no `mode` field. I was about to reject it as malformed. Should I?**

Don't reject it. Under the 2026-07-28 Model Context Protocol (MCP) specification, clients MUST treat an elicitation request without a `mode` field as form mode.

Elicitation requests, which servers use to ask users for information, MUST include two parameters: `mode`, a string that is either `form` or `url`, and `message`, a human-readable string explaining why the interaction is needed. The one exception is that form mode requests MAY omit `mode` for backwards compatibility, in which case it defaults to `"form"`. URL mode requests always need `mode`, and `message` is required in both modes.